# Monitoring spec: signals to watch around a Claude Fable 5.2 cutover

These signals suit a Messages API service that is moving from `claude-fable-5-1` to `claude-fable-5-2`.

**Signal 1: rate limit headroom (check before cutover).**
Claude Fable 5.2 has a rate limit of its own, apart from the one shared by Claude Fable 5.1 and Claude Fable 5. Look up your limits ahead of shifting production traffic, and track the new model separately.

**Signal 2: responses with no text.**
Count responses that stop with `stop_reason: "max_tokens"` after a `thinking` block and before any text. Thinking tokens count toward `max_tokens`, so a small limit can be used up early. The requests at risk are those that fit on Claude Fable 5.1 thanks to a prompt line discouraging thinking, since such a line doesn't keep Claude Fable 5.2 from thinking at `medium` effort and above. Respond by raising `max_tokens` or lowering effort.

**Signal 3: prefix check failures.**
A prefix check fails when `system`, `tools` or earlier messages change mid-conversation and thinking blocks are sent back. What to watch depends on `prefix_mismatch_behavior`:

| Value | Result of a mismatch | Watch |
|---|---|---|
| `"error"` (default) | 400 error | The 400 errors |
| `"drop_block"` | Affected blocks dropped | `input_transformations` entries |

Setting `"drop_block"` requires the `thinking-binding-controls-2026-08-01` beta header. Keep it only until the history edits are fixed, and watch output tokens meanwhile, because dropped blocks can increase them.

**Signal 4: cost per session at high effort.**
For agentic coding at levels such as `xhigh` and `max`, track subagent activity. Anthropic observed Claude Fable 5.2 launching subagents for self-review where Claude Fable 5.1 had not, and subagents can account for much of a session's cost.